Supplier intelligence, supplier products, a negotiation playbook, expert insights and market insights are five subjects that appear as tool names in a Claude marketplace listing. The exact identifiers, in that same order, are `get_supplier_intelligence`, `list_supplier_products`, `get_negotiation_playbook`, `list_expert_insights` and `list_market_insights`. The listing that provides them is Tropic, which a user connects through its "Add to Claude" option.